AI Fluency for Scientists (beta), a Claude Academy course, supplies a literature-review prompt template for Claude. The learner fills in the two bracketed blanks before sending it:

```
I'm a [your role] and my work focuses on [your research area]. Search for credible sources that show how people have used AI to transform how they work. I want peer-reviewed studies and reports from serious institutions, not blog posts or marketing.

Give me a table: what they did, what evidence there is that it worked, and a link.
```